`error.details.error_code` holds the value `transcript_read_server_busy` when a Compliance API 429 comes from no request budget. It means that too many large session transcripts are being read at once; your organization has not exceeded the shared limit or any other budget. The response has the same 429 status and `rate_limit_error` type as real rate-limit responses. Match on the error code to identify it, since the message text might be reworded.